**Retention terms when the Claude API answers the model calls**

What a self-hosted Claude Managed Agents server sends to the model, and what the model returns, falls under terms that depend on which service answers those calls. When that service is the Claude API, the default inference provider, retention follows your organization's agreement and settings with Anthropic. The calls are treated like any other Messages API call under one arrangement that an organization may hold: legacy zero data retention, or Legacy ZDR.